A chief information officer at a regional insurer wants to tell her board, in a few words, how far along the company is in dealing with its old software and where it could go next. Anthropic's code modernization playbook offers a scale for this. Chapter 07, "Getting started with code modernization," gives an example modernization maturity model, a ladder that describes how an organization handles its legacy systems. Its four levels, from lowest to highest, are Ad hoc, Planned, Systematic and Optimized. The playbook says organizations typically progress through four such levels, with each one building on the one before. To use it, she compares her company's habits with the description of each level, picks the closest match, and treats the next level up as the direction to chart.